**Q: I added my own subtotal row to a model that follows Anthropic's 3-statement-model skill. It isn't among the bold rows that the formatting reference names, but I assume it should be bold anyway. Is that correct?**

Yes, it should be bold. The formatting reference of the 3-statement-model skill in the GitHub repository anthropics/financial-services requires bold font for the numerical values of all total and subtotal rows. The stated purpose is to distinguish aggregated figures clearly from individual line items.

The reference does name specific rows for the Income Statement, Balance Sheet and Cash Flow Statement tabs, but it notes that this list is non-exhaustive. Its instruction is to "Apply bold formatting to any row that represents a total, subtotal, or summary calculation across the model." A custom subtotal falls under that rule.